**Q: Our estimators obsess over price. Why does the Claude for Manufacturing quoting skill make such a fuss about the delivery date?**

The `date-and-load.md` reference in the plugin's quote-build skill argues that an accurate price does not rescue a quote whose date is wrong. In its words, "A price that is right and a date that is wrong is a bad quote." Its reason is that the date is frequently the thing the customer actually cares about.

The file also claims that quoting a date the shop cannot hit loses a customer twice. The first loss comes when the job ships late. The second comes at the next RFQ (request for quotation), when the customer remembers the late delivery.